Twenty-four hours is how long the scheduled verifier tolerates an Access Transparency event that no signed checkpoint covers yet. For a short while after an event appears, its index can sit beyond the newest published checkpoint of the transparency log (beta), and nothing is wrong. `axt-verify run` notes the event, tries again on subsequent runs, and turns it into a failure only if coverage takes longer than that limit. Until then the event's reported outcome is Pending.